A plant running SAP, SolidWorks, Limble or an in-house manufacturing execution system (MES) is not turned away for lacking a supported connector. Its system is named during setup and works from exported files. At the end of setup, the twelfth step of `onboarding` describes the ways it could be connected, but nothing is connected at that point. Building the connection, at a time the plant picks, is the job of `custom-connector`, another skill in the Claude for Manufacturing plugin.